A podcast tool starts transcribing an episode and tells Claude that the job is under way. Claude's reply is cut off by `max_tokens` mid tool call, so the app drops it. The first ten minutes of transcript are now ready, and the developer wants to slip them in.

The job is an async tool call on the Claude Messages API. The last `user` message holds its first running result, the initial `tool_result` with `status: "running"`, and a message can contain only one result per call. The partial transcript is also a running result. Output doesn't belong in a first running result, so that block stays as it is.

One option is to keep waiting and include the partial output in the call's final result. To deliver it sooner, send the request again, then send the output as a late result (another `tool_result` for the call) after Claude's response.